**Team feedback on Agent Skills**

Team feedback is a way to refine an Agent Skill, the `SKILL.md` instruction package that Claude loads when relevant. Share the Skill with teammates and observe their usage. Ask three questions: Does the Skill activate when expected? Are the instructions clear? What is missing? Then incorporate the answers, which address gaps in the author's own usage patterns.